**Q: Do `SessionMode`, `PromptHint`, and `AgentRow` show up in VS Code for a Claude Code mod?**

Only `AgentRow` does, and only in one view. All three are render sites, meaning extension points in Claude Code's interface that a mod's `ui.render` hook receives as the value of `e.component`.

`SessionMode` and `PromptHint` render in the Terminal and the Desktop app, so the VS Code extension won't draw them.

`AgentRow` renders in the Terminal and in VS Code's Focus view, and Desktop is not among its apps. It also has a version floor: v2.1.326 or later of Claude Code or of the extension. If an `AgentRow` customization is missing in VS Code, check the extension's version and whether you are in Focus view.